**Q: Does the approval setting only cover strangers who find our Claude org at signup? What about when one of my teammates invites somebody?**

It covers both. In a Claude Team or Enterprise organization, the admin picks a New member approval mode, either "Approve automatically" or "Require admin approval." That mode handles join requests from organization discovery, the feature that lets people find your organization when signing up with a work email, and it also applies to invitations sent by existing members of your organization.

So a teammate's invitation follows the same mode as a discovery request. The setting is under User provisioning in Organization settings > Organization and access.